The Zoom Video SDK gives web developers full control over the UI and offers two ways to build it, according to the `build-zoom-video-sdk-app` skill in the partner-built Zoom plugin in Anthropic's knowledge-work-plugins repository. The first option is the UI Toolkit, a set of pre-built React components that the skill labels low-code. The second is a custom UI, which the developer builds using the SDK APIs.